The Claude Messages API endpoint `/v1/messages`, when its `messages` array holds one or more entries with `role: "system"`, is what the data handling terms for mid-conversation system messages apply to. No other endpoint is named in those terms. A mid-conversation system message adds a system instruction partway through a conversation without editing the top-level `system` field. For such requests on supported models, the status is HIPAA eligible and zero data retention eligible, with restrictions applying to Covered Models on the zero data retention side.